It took Rafael, a construction estimator, most of an afternoon to walk Claude Cowork through a bid summary: which folders hold the supplier quotes, which template to fill, what order to work in. Next month he needs the same thing, and he does not want to write a procedure document by hand.

He can create a skill, an instruction file for repeating a specific task, with a prompt. The method is to run through the workflow the way he normally would and then, at the end of the work, ask Claude to turn it into a skill. The built-in skill-creator captures the steps, the templates and the source locations. Since Rafael has just finished the bid summary, this is the moment to ask, and next month's run takes one prompt.